**Session budgets in Claude Managed Agents**

An agent that works on its own decides for itself how many model requests and searches a task takes. Claude Managed Agents gives developers a way to bound that spending: the session budget, an optional hard ceiling in dollars. Managed Agents is in beta under the header `managed-agents-2026-04-01`, on the Claude API, Claude Platform on AWS, and Claude Models on Google Cloud (Anthropic managed).

The mechanism rests on a quantity called list cost. As a session runs, the platform continuously prices whatever it consumes at public list rates and keeps a running total. Three things feed that total. Model tokens are priced at the list price of each model that served them. Web searches add $10 USD per 1,000 searches. The time the session spends running adds $0.08 USD per hour. Once the total reaches the budget, the platform issues no further model requests. A deployment accepts the same budget and applies it to each session it starts.

List cost and contracted price are different numbers. An organization with negotiated discounts still hits the cap at the moment the list-price total does, so the amount it is billed might come in below the cap.

Reaching the ceiling pauses a session and does not end it. The session becomes idle with a `stop_reason` of `budget_reached`, and it keeps its history and its sandbox just as any other idle session does. Changing or removing the budget resumes the work that the budget paused.